Tired of access requests, the administrator of a university research cluster used a broad wildcard so that one literature-search tool could call Claude. Later she notices that an unrelated student's pod has obtained Claude API credentials too.

The cluster uses Workload Identity Federation (WIF), where a federation rule decides which Kubernetes tokens can be exchanged for an Anthropic access token. Each pod token has a `sub` claim of the form `system:serviceaccount:<namespace>:<service-account>`, and the rule's `subject_prefix` is compared against it. A trailing `*` makes the comparison a prefix match.

Her rule set `subject_prefix` to `system:serviceaccount:*`. That value matches every service account in the cluster, so any pod can obtain a federated Anthropic token. Naming the namespace and service account in full, with no wildcard, and requiring an audience narrows the rule to the intended workload:

```json
"match": {
  "subject_prefix": "system:serviceaccount:research:lit-search",
  "audience": "https://api.anthropic.com"
}
```